A game studio's producer is tired of creating a fresh call for the team check-in each morning. He wants one request that sets up the whole series at the same hour.

In the Zoom REST API this is a recurring meeting with a fixed time. The Meeting Automation guide in the Zoom plugin, a partner-built Claude plugin in Anthropic's knowledge-work-plugins repository, posts to `/v2/users/me/meetings` with `type: 8` and adds a `recurrence` object that describes the pattern. That object has its own `type`: 1 means daily and 2 means weekly. Its `repeat_interval` sets the frequency, so 1 on a daily meeting means every day.

```javascript
const axios = require('axios');

await axios.post(
  'https://api.zoom.us/v2/users/me/meetings',
  {
    topic: 'Daily Standup',
    type: 8,  // Recurring with fixed time
    start_time: '2024-01-15T09:00:00Z',
    duration: 15,
    timezone: 'America/Los_Angeles',
    recurrence: { type: 1, repeat_interval: 1, end_times: 90 }
  },
  {
    headers: {
      'Authorization': `Bearer ${accessToken}`,
      'Content-Type': 'application/json'
    }
  }
);
```

The producer should keep the two `type` fields apart, since the outer one is 8 and the inner one is 1.